A travel-guide publisher runs a coordinating agent with a few named helpers: one checks facts, and another edits style. Once a year, hundreds of destination pages need refreshing in stages. The developer assumes he must build a second agent for that bulk job and leave the helpers on the first.

One agent can have both. In Claude Managed Agents, dynamic workflows, which let an agent run many agents in phases as a background workflow run, can be combined with a roster of agents. The two sit in the same `multiagent` configuration of type `multiagent_20261001` on the agent:

```
multiagent: {
  type: "multiagent_20261001",
  subagents: {...},
  workflows: {type: "enabled"}
}
```

The `{...}` stands for his existing subagent settings. He also adds a line to the system prompt that says when to start a workflow run, such as when a request covers the annual refresh.